**Environment lifecycle activities (Claude Compliance API)**

`environment_created`, `environment_archived`, `environment_deleted` and `environment_updated` are activity types in the Claude Compliance API feed, `GET /v1/compliance/activities`. They record, respectively, that an environment was created, archived, deleted or updated. Each of the four includes an `environment_id` string, the tagged ID of the environment concerned, along with an `actor` and optional `id`, `created_at`, `organization_id` and `organization_uuid` fields.